**Do we need to write and host the thing that runs Claude Tag's work? Where does a Slack task execute?**

Hosting is one of the things Claude Tag, Anthropic's hosted Slack app, takes care of. Each Slack thread gets a Claude Code session, and that session runs in a sandbox Anthropic runs or in the environment your organization pins. It operates under an agent identity of its own. The work doesn't run on the machine of the person who tagged `@Claude`. A Slack bot built on the Claude API is the contrasting case: there your team writes the software and hosts it yourselves.